`not given` is what an approval record shows when the person approving declines to state a name. The skill does not fill the gap from git config, an email address or the session account. Instead it uses only the name the person supplies, requesting it within the same turn when it is missing. This applies to records such as a quote release, a Gate 3 model confirmation or a supplier choice. Claude for Manufacturing sets the rule in `approval-gates.md`: "The name on a yes is the one the person gave."